**Do I have to re-explain my memo format and instructions every time a new research question comes in?**

No. After you add your legal research working folder in the Claude desktop app with **+ Add folder**, save it as a project. The working folder is the local folder that holds the research request, the relevant facts and a prior memo in your house format. Saving it as a project keeps your memo format, instructions and memory attached for the next question you research in Claude Cowork. Claude reads from the folder and writes the memo back to it.